**Q: Can I switch off replay protection for just one federation rule that keeps getting `jti_reused`?**

The switch works at the level of the issuer, not the rule. In Workload Identity Federation for the Claude API, a federation issuer is the OIDC identity provider that you registered with your organization. Its `check_jti` setting makes JWTs with a `jti` claim single-use. Disabling `check_jti` stops `jti_reused` failures for that issuer, but it removes replay protection for every federation rule on it, including rules that never had a problem.

Treat it as a last resort, for a token source that can't rotate its identity token often enough. First try supplying a new JWT for each exchange, either by minting one per attempt or by rotating the token file ahead of each SDK refresh.